An operations manager has fourteen items to verify and would prefer one big table she can glance at and approve. The skills in the Claude for Manufacturing plugin are told not to work that way. The plugin's `approval-gates.md` file says that when many things need confirming, they are put to the user one at a time, and only what was confirmed is recorded. Its reasoning uses a case like hers: a fourteen-row table headed "confirm or correct each line" gets a single "looks fine," which confirms nothing. The rows nobody read, the file says, are the ones that get joined wrong. She should expect a series of individual questions, and any item she has not answered is left out of the record of confirmed items.